**Design note: planning the next round of a lease summarization pipeline**

*Context.* A team summarizing sublease agreements with Claude is using the Claude Cookbook guide "Summarization with Claude" (August 7, 2024) as its starting point. That guide scored three prompts with Promptfoo, an open source LLM evaluation toolkit, in a recorded run on the older models Claude 3.5 Sonnet and Claude 3 Haiku.

*Evidence.* The prompt `summarize_long_document` earned the top mean score on both models, roughly 1.48 on Claude 3.5 Sonnet and 1.52 on Claude 3 Haiku. Next came `guided_legal_summary`, at 1.33 and about 1.44. Last was `basic_summarize`, at about 1.09 and 1.42.

*Limits of the evidence.* All of the test data was notional: Claude generated some documents, and the others came from the SEC government website. The guide anticipates stronger results with real data, since more is then known about the particular problem set. The team will therefore evaluate on its own agreements.

*Planned changes,* each drawn from the guide's recommendations for iterative improvement:

- **Add examples to the advanced prompts.** Multi-shot prompting (including sample summaries in the prompt) worked well as an early attempt, and the guide advises combining it with the advanced techniques.
- **Revise prompts one issue at a time,** such as conciseness or completeness.
- **Compare chunking strategies,** that is, alternative ways of splitting long documents into parts.
- **Introduce post-processing steps** that improve a summary after Claude has written it.